The dcf-model skill, found in the model-builder plugin of Anthropic's financial-services GitHub repository, tells Claude to add borders around all major sections of a discounted cash flow (DCF) model built in Excel. It lists a borderless model among its wrong patterns. In the skill's account, such a workbook has no section delineation and its cells blend together, which makes it difficult to navigate and means it is not client-ready.